**Q: One setting in my long-running Claude agent has to change, and I know it will blow the prompt cache. When should I pull the trigger?**

Choose a natural break, such as the first request after a compaction (the step that stops a long loop from carrying its whole history forward). Avoid the request that triggers the compaction. That request still carries the full conversation, so the change makes it write the whole conversation to the cache again.

One exception matters. On Claude models that run the prefix check, edits to the system prompt or `tools` can still get a 400 error at that break. Send those changes in `messages` instead, where your platform supports it.